The Claude Code extensions for VS Code and JetBrains are not part of "(local mode)", the HIPAA configuration's term for local sessions in the terminal, the Code tab of Claude Desktop, or Cowork in Claude Desktop. When a Claude Enterprise organization has the HIPAA configuration applied, both extensions keep working. The organization's Business Associate Agreement (BAA) with Anthropic doesn't cover them, however. The full list of Eligible Services appears in Anthropic's HIPAA-ready offering Implementation Guide.